An IT administrator named Gwen supports forty colleagues. She gave them a Model Context Protocol (MCP) server that runs on each person's computer, and now every new or replaced laptop means another round of installing and configuring.

That repeated work comes with local MCP servers, which require installation and configuration on each device. A remote MCP server avoids it, and this accessibility is its key advantage. Because it is hosted on the internet, it is available from any MCP client, meaning an application that supports MCP, as long as that client has an internet connection. If Gwen's team offers the integration as a remote server, colleagues who use Claude add its URL as a Custom Connector and complete whatever authentication the server asks for, without installing the server on their machines.